**One failed prompt in my nightly Ruby script showed up as three requests to the Claude API. Is that a bug in my code?**

Probably not. The Anthropic Ruby SDK retries certain errors on its own. Its `max_retries` option defaults to 2, so the first try plus two retries makes three attempts in all. You can change the number in two places. Setting it on the client changes the default for all requests, and 0 disables retries. Setting it in `request_options` affects one call only.

```ruby
# Every request from this client: no retries
anthropic = Anthropic::Client.new(max_retries: 0)

# This call only: up to five retries
anthropic.messages.create(
  max_tokens: 1024,
  messages: [{role: "user", content: "Summarize last night's build."}],
  model: :"claude-opus-5-6",
  request_options: {max_retries: 5}
)
```